**Q: Balances and positions come back fine from Schwab, but the tax lot tool gives a 401. What's going on, and can Claude just calculate the gains from transactions?**

Schwab's unrealized gain, tax lot, realized gain and cost-basis preference tools can return `401 Unauthorized` while every other tool answers. That happens when the advisor's login isn't entitled to cost-basis data.

As for calculating: the Schwab read rules in Anthropic's Claude for Financial Advisors plugin forbid it. Claude must never work out a gain, a cost or a holding period from transactions or positions as a substitute. It is told to treat the response as the tool's error, quote it, and mark the gain, lot, holding-period and cost-basis fields as not available.